Two weeks is the development time that Anthropic's customer case study reports for a fully agentic research product aimed at compliance analysts. The product performs open-source intelligence research and is summarized in the phrase "Perplexity for AML compliance," AML being anti-money laundering. The compliance company Parcha built it, and the framework it relied on was the Claude Agent SDK.